The audience table in the stakeholder-summary skill (commercial-legal plugin, Anthropic's claude-for-legal repository) describes what various readers want from a contract summary. It says finance cares about total cost of ownership, renewal price risk and off-balance-sheet commitments, but not governing law. Security or IT cares about data handling, subprocessors, SOC 2 and where data lives, and not about anything else. An executive sponsor cares whether the deal will embarrass the company and whether legal is a blocker, and does not care about details.